# By Value or by Reference: Two Forms of `tool_addition`

Mid-conversation tool changes (beta) let an application give Claude a new tool between turns by appending a system-role message to `messages[]`. The examples are Python and assume a supported model such as Claude Fable 5.1 (Claude Sonnet 5 is not supported).

## By reference

The block only names the tool. The tool has to be declared in `tools[]` already, with `"defer_loading": True` if it begins hidden.

```python
{"role": "system", "content": [
    {"type": "tool_addition", "tool": {"type": "tool_reference", "name": "query_archive"}},
]}
```

Either beta header works for this form: `inline-tools-2026-09-15` or `mid-conversation-tool-changes-2026-07-01`.

## By value

The block carries the full definition instead of a `tool_reference`.

```python
{"role": "system", "content": [
    {"type": "tool_addition", "tool": {"type": "tool_definition", "definition": {
        "name": "query_archive", "description": "Search archived records",
        "input_schema": {"type": "object", "properties": {"term": {"type": "string"}}},
    }}},
]}
```

Only `inline-tools-2026-09-15` permits this, on the Claude API, Claude Platform on AWS, Claude Models on Google Cloud (Anthropic managed) and Microsoft Foundry. A definition sent under an existing name replaces the earlier one from that point on, and `tools[]` stays as first sent. The computer use and browser use tools are an exception during the beta: they are declared in `tools` and added by reference.

## Consequence for Bedrock Mantle and Vertex

These two platforms offer `mid-conversation-tool-changes-2026-07-01` alone, and that header is limited to references. An application there must list every tool that it may later add in `tools[]` when the conversation begins, deferring the ones that start hidden.